**Entry format in `sshHostAllowlist`**

`sshHostAllowlist`, the key that names the hosts allowed for SSH remote sessions in Claude Desktop on third-party (3P), accepts three kinds of entry: an exact hostname, an IP address, or a `*.` wildcard. The wildcard `*.dev.example.com` covers `dev.example.com` itself as well as its subdomains at any depth. Letter case makes no difference to a match, and a `user@` prefix is ignored. Entries place no restriction on the port. SSH remote sessions on 3P require Claude Desktop 1.40609.0 or later.